**Surviving retries and restarts without storage**

Two events can disturb a webhook-driven fixer: Sentry may retry a delivery, and the server may restart partway through a fix. In one Claude Managed Agents example, a retry launches no duplicate fix, and a restarted server resumes the existing session once the issue is delivered again or `npm run fix` is run for it. The server keeps no store of its own, because session metadata identifies the Sentry issue and the event log records progress. This design belongs to the host of the sentry-autofix quickstart in anthropics/claude-quickstarts.